**December 2024 on Claude Platform, date by date**

*December 4.* The month's first change was in the Developer Console, the web interface for a Claude API account. The API keys page received two new columns, **Last used at** and **Cost**, and the table became sortable by any column. An administrator could order keys by spending or by how recently each had been used.

*December 17.* Anthropic released official SDKs (client libraries) for two more languages. The Java SDK, at github.com/anthropics/anthropic-sdk-java, and the Go SDK, at github.com/anthropics/anthropic-sdk-go, both came out in alpha. Their paths then diverged. Java advanced to beta on January 31, 2025, and Go followed on March 31, 2025.

The same day, the Token counting API stopped needing a beta header, the request header used to enable a beta feature. It calculates the token count of messages before they are sent to Claude. Token counting was not new: it had been added on November 1, 2024, so about six weeks separated its introduction from the removal of the header.

*December 19.* The Message Batches API, which processes large batches of messages asynchronously, gained a delete endpoint.

When you read code or tutorials from this period, these dates explain some oddities. A sample written in November 2024 may send a beta header for token counting, and a Java or Go example written before December 17 cannot be using Anthropic's official SDK for that language.